**Which Claude models lock their thinking blocks to an account, and what happens outside it?**

As part of preserved thinking, which decides whether Claude can use thinking blocks sent back from earlier turns, blocks from six models work only in the account that produced them or in a linked account:

- Claude Fable 5.2
- Claude Mythos 5.2
- Claude Opus 5.6
- Claude Sonnet 5.6
- Claude Sonnet 5.5
- Claude Haiku 5.5

Send one of those blocks from any other account and the API drops it. You aren't billed for the block, and the drop doesn't fail the request. What counts as your account depends on the platform you use.